An IP counsel has just been served with a complaint and has not yet formed a view of the case. He hopes Claude will supply the company's story when he logs the matter.

The `/matter-intake` skill in the litigation-legal plugin of Anthropic's claude-for-legal repository does not decide a matter's initial theory. It captures what the user says and does not invent one. The initial theory is a one-paragraph account built from the intake questions: "What's our story?", "What's theirs?", "What's the pivot fact?" and an initial posture of `fight | settle | investigate | wait`.

The answers have to come from him. What he gives is written into `matter.md`, the narrative intake file, with an `SME VERIFY` tag stating that the theory at intake is a working hypothesis to confirm with outside counsel before any filing or material communication that assumes that framing.